Anyone looking for the log entry format, the surface-ratio rules, the tracking of the sources checklist or the detailed needle-finding process behind `investigation-add` will not find them spelled out in that skill's own file. In the Employment Counsel plugin (employment-legal) of Anthropic's GitHub repository anthropics/claude-for-legal, `investigation-add` points to a separate reference skill and says to "load it before doing substantive work." That reference skill is `internal-investigation`.